**Q: Could someone show me what the Mac version of the Box secret script for Claude Desktop looks like? And is hardcoding the secret in it okay?**

On macOS, the client secret helper script for the Box connector in Claude Desktop on third-party inference is a shell script that prints the Box OAuth client secret as JSON:

```bash
#!/bin/sh
printf '{"clientSecret":"%s"}' "YOUR_BOX_CLIENT_SECRET"
```

Save it at a path such as `/opt/corp/bin/box-mcp-secret` and mark it executable.

Hardcoding works, with a catch: a secret written into the script is readable by anyone who can read the file. Where your Macs have a secret store or vault CLI, have the script read the secret from there instead. Deliver the script through device management to a folder that only administrators can change.